The team behind a feature-flag service has taught its OAuth server to accept signed tokens from agents in Claude Managed Agents, and everything works. Then a customer tries to reach the same MCP server from Claude Tag, and the token fails verification.

The rejection is expected. The checks the team built are for workload authorization grants, the short-lived JWTs that identify an agent and its organization (in beta, available by request). Those grants and checks apply to Claude Managed Agents only. Claude Tag issues tokens in another format, and they do not pass the same checks.

To accept Claude Tag's tokens as well, the team follows Claude Tag's own setup, "Connect an authorization server", at `https://claude.com/docs/claude-tag/admins/federated-access/authorization-server`.